**Q: I'm new to building MCP servers. What should a tool's description actually say?**

The tool-design reference in the `build-mcp-server` skill (`mcp-server-dev` plugin) calls the description "the contract", the only thing Claude reads before deciding whether to call the tool. It advises writing a one-line manpage entry plus disambiguating hints, covering what the tool does, what it returns and what it doesn't do:

```
search_issues — Search issues by keyword across title and body. Returns up
to `limit` results ranked by recency. Does NOT search comments or PRs —
use search_comments / search_prs for those.
```

Stating what the tool doesn't do prevents wrong-tool calls. By contrast, the reference warns that with `search_issues — Searches for issues.` Claude will call the tool for anything vaguely search-shaped, including things it can't do.